**Five of us are testing a Claude plugin and we keep passing zips around. Is there a tidier way to stay on one copy?**

Yes. Use a marketplace, a Git repository that lists plugins in a `marketplace.json` file, in place of individual zip uploads. Push the plugin folder to a repository set up that way and share the repository URL with the team. Each tester then opens their plugins page in claude.ai (https://claude.ai/customize/plugins/yours), selects **Add > Add marketplace**, and enters the URL. Because all five of you install from one repository, everyone gets the same copy of the plugin. Uploading a zip puts the plugin on the uploader's own account, which suits one person testing alone.